A teammate reviewing the storage design of a board-game rules assistant asks what Anthropic can open and erase in the company's S3 bucket. Under Enterprise Frontier Safeguards (EFS) on Claude Platform, two IAM roles in the Terraform setup cover transcripts and review files, and each session names its job in a source identity.

The transcripts role uses `anthropic-efs-transcripts`, `anthropic-efs-transcripts-removal` and `anthropic-efs-transcripts-check`. It writes, lists and permanently deletes under `transcripts/`, yet cannot read a transcript.

The review role uses `anthropic-efs-review-cases`, `anthropic-efs-review-responses` and `anthropic-efs-review-removal`. Deleting belongs to the removal identity alone, whose only S3 actions are listing versions and deleting review cases, summaries and notices. Either of the other two holds all the role's remaining grants. This role cannot read a transcript, nor write, change or delete your responses.